Hannah manages budgets and timelines for a corporate legal department. She suspects someone has already built a skill for legal project work, and she wants to look for it and add it.

Two commands in the Legal Builder Hub plugin, from Anthropic's `claude-for-legal` repository, cover the job:

```
/legal-builder-hub:registry-browser [query]
/legal-builder-hub:skill-installer [skill]
```

The first searches the watched registries, the GitHub collections of community skills on her list, for whatever she puts in place of `[query]`. Once she finds a candidate, the second installs it in a set sequence. It gates the skill against the allowlist, fetches it, shows the raw SKILL.md, trust-checks it, runs QA, and then installs it. The allowlist comes first because it is checked before the installer reads any third-party content.